# Skill names as commands in Claude Agent SDK sessions

In the Claude Agent SDK, a skill is a set of instructions stored in a `SKILL.md` file, and it becomes usable once that file exists. There are two paths into it. On the first, Claude chooses the skill because a request matches the skill's description. On the second, the developer chooses it by sending `/<name>` as the prompt, which is called dispatching the skill directly.

The Python SDK dispatches a skill named `security-check` like this:

```python
import asyncio
from claude_agent_sdk import query, ClaudeAgentOptions, ResultMessage


async def main():
    async for message in query(
        prompt="/security-check", options=ClaudeAgentOptions(max_turns=10)
    ):
        if isinstance(message, ResultMessage) and message.subtype == "success":
            print(message.result)


asyncio.run(main())
```

Two messages in the stream matter here. The init message has a `slash_commands` array that includes the skill's name. The run, if it succeeds, finishes with a `success` result, and the text of that result is what the skill produced. For a security scan, the text is the findings, and the loop above prints it from `message.result`.

Names can collide with skills that ship in the product. Claude Code bundles two skills called `code-review` and `verify`. Custom command files in `.claude/commands/` also create slash commands named after the file, so `.claude/commands/deploy.md` creates `/deploy`. When such a file borrows a bundled name, as `.claude/commands/code-review.md` does, the file's command shadows the bundled skill. The `slash_commands` array does not show two entries in that case. It lists the name a single time, so the array alone gives no sign that a command file has taken the name over.